**Stored keys that fall behind the transparency log's signers**

Signing keys of the beta Access Transparency transparency log can change, so a copy saved last month may lack a key in use today. The symptom is a checkpoint (the log's signed statement of its size and root hash) with a signature line whose `key_hash` matches nothing in the copy. That mismatch is the trigger to re-read the Compliance API endpoint `GET /v1/compliance/transparency_log/keys`. Two designs are valid: keep the keys locally and refresh on that trigger, or skip local storage and fetch them per run.